Running the verification matrix headlessly takes one command, `bun run verify`, while checking types takes another, `bun run typecheck`. The full sequence from the workshop folder looks like this:

```sh
cd phase-3-verify
bun install
bun run verify
bun run typecheck
```

Both scripts belong to `phase-3-verify`, the Vite + React todo app that forms phase 3 of the How We Claude Code workshop in anthropics/cwc-workshops.